**I set `BetaLocalFilePolicy`, and my browser runs in a separate container. Are upload paths protected?**

No. The path checks that ship with the Claude SDK's beta browser toolset, `BetaLocalFilePolicy` in Python and `BetaNodeFilePolicy` in TypeScript, give no protection to a remote browser. A remote browser is one that doesn't share a filesystem with the SDK process, and a browser in another container fits that description.

Two different filesystems are involved. The shipped policy checks a path on the filesystem of the process running the SDK, while the browser reads and writes its own filesystem. The check is therefore made in a different place from where the file access happens. The same limit applies to a browser reached at a DevTools URL or one from a hosted service.